**Q: No `create` or `delete` on workspace members in the Anthropic Rust SDK? What am I supposed to call?**

Call `add` and `remove`. The Anthropic Rust SDK uses those names in place of `create` and `delete` on the members of a workspace, and also on the workspaces that belong to a federation rule or to a service account:

- `client.organization().workspaces().members()` has `add(MemberAddParams)` and `remove(MemberRemoveParams)`.
- `client.organization().federation().rules().workspaces()` has `add(WorkspaceAddParams)` and `remove(WorkspaceRemoveParams)`.
- `client.organization().service_accounts().workspaces()` has `add(WorkspaceAddParams)` and `remove(WorkspaceRemoveParams)`.

On all three resources, `add` sends an HTTP `POST` and `remove` sends an HTTP `DELETE`.